An on-call engineer named Devendra had spent too many nights digging through outages by hand and wondered how much code it would take to have an agent help investigate them. At Code w/ Claude 2026, the workshop "Ship your first Managed Agent" addressed that question directly. Its description said attendees would build and ship a working incident-investigator agent on Anthropic's Managed Agents platform, "all in six functions."

The steps listed were concrete: define an Agent, an Environment, and a Session, stream events, and wire up custom tools. The example project matched the job Devendra had in mind, and the stated scope of six functions gave him a sense of the size of the build. Anthropic's Koki Yoshida was the listed leader of the workshop, scheduled for 11:00 – 11:45.